SEP-1034 is a Model Context Protocol (MCP) proposal titled "Support default values for all primitive types in elicitation schemas". Tapan Chugh created it on 2025-07-22 as a Standards Track proposal, and its status is Final. Elicitation is the MCP feature that lets tools request information from the user on demand. Because SEP-1034 is Final, it is preserved as a historical record of the design as accepted. Protocol changes made after finalization do not appear in it, so the current MCP specification and its changelog hold the authoritative requirements.